Your log shows `vault.deleted` followed by `vault.archived` for one vault, and a handler that trusts the latest arrival would now mark a deleted vault as archived. Claude Managed Agents (beta) webhooks can arrive this way. A session can show a similar reversal, with `session.status_idled` coming in before a `session.outcome_evaluation_ended` whose outcome was produced earlier. The dependable source of state is the resource you fetch through the API. The cause is the ordering rule for these webhooks: events aren't guaranteed to be delivered in the order they occurred.